A trainer at a property agency is preparing a handout on what Claude does in the background while staff edit leases, slides, and emails. He assumed it was identical in each program, but the request counts differ.

Claude for M365 sends helper requests, meaning requests other than chat messages, to the same model endpoint, and some are specific to an app. In Word and PowerPoint, they check how the document or a slide looks after Claude edits it. In Word, they also check Claude's reasoning before it edits legal language.

Outlook has three of its own. They rewrite a passage the user selects in a draft, and they learn the user's writing style from recent sent mail each time the user agrees to it. While learning draft preferences is on, they also learn those preferences from the user's edits to drafts. That learning is off unless Anthropic turns it on.